**Q: Someone revoked one of our MCP tunnel tokens. What does that look like in Claude's activity log, and can I tell which token it was?**

A: In the Claude Compliance API activity feed, `GET /v1/compliance/activities`, the event is an activity of type `tunnel_token_revoked`. It records that an access token for MCP tunnels was revoked. The required `token_id` field identifies the token. You may also get `token_name`, which holds the name the administrator gave the token when it was created. That field is optional and can be null, because a token might never have been named, so match on `token_id` and use `token_name` only as a readable label. To list just these events, filter by type:

```
GET /v1/compliance/activities?activity_types[]=tunnel_token_revoked
```